Grace manages a chain of laundromats and has already reviewed her agent once this week. She wants to check again without breaking anything, and she is also having second thoughts about how the agent was designed.

Checking again is safe. The `wrap-up` skill in the GitHub repository anthropics/launch-your-agent is idempotent, meaning that running it again just refreshes the overview page and the tables for her Claude Managed Agent. She can type `/wrap-up` in Claude Code as often as she likes.

Her second thoughts belong elsewhere. The skill tells Claude not to re-litigate design decisions during a wrap-up, because its job is to report and suggest. Changes go through the `/launch-your-agent` skill, or a plain conversation, afterwards. Grace can read the refreshed summary first and then take her redesign there.